`inferenceStreamIdleTimeoutSec` sets the extra seconds that Claude Desktop on 3P waits for model output on a Gateway-provider stream that sends only keep-alive pings, and it accepts values from 300 to 1,800. The Code tab does not benefit from the upper part of that range. A session on that tab ends after 16 minutes of silence, so any value above 900 makes no further difference there.